A wedding-planning startup has a C# booking site and a Go worker, and both draft vendor emails with Claude through a gateway that wants its own token. Since upgrading, neither can be given that token and the API key as two credentials.

C# SDK v13 and Go SDK v2 clients hold one credential, so the token stays as the credential and the key travels as a plain header. In C#, keep `AuthToken` and add `X-Api-Key` through `ExtraHeaders`. In Go, keep `option.WithAuthToken` and add the header with `option.WithHeader`:

```go
client := anthropic.NewClient(
	option.WithAuthToken(gatewayToken),
	option.WithHeader("X-Api-Key", apiKey),
)
```

One change is needed outside the code in both languages. The gateway must drop its `Authorization` header before forwarding, because the Claude API expects a single credential on each request.